A self-hosted environment limits which resources a Claude Managed Agents scheduled deployment (beta) can attach. Memory stores are allowed, while `file` and `github_repository` resources are not, since those two need a cloud environment. The route for attaching memory stores is also restricted: the deployment form in the Claude Console does not currently offer them for self-hosted environments, so use the API or the SDK. A scheduled deployment is the feature that lets an agent start sessions on a cron schedule.